**Review quiz with answers: vaults in the Claude Managed Agents Ruby SDK**

These four questions cover vaults, the Managed Agents objects that store credentials for MCP servers. The methods are under `client.beta.vaults`.

**1. A log line shows `vlt_01ABC...`. What produced this ID, and how could it be tied to a customer account?**
The `vlt_` prefix marks a vault ID, returned as `vault.id` from `client.beta.vaults.create(display_name: "Alice", metadata: {external_user_id: "usr_abc123"})`. The `metadata` hash is where the application records its own ID for the end user.

**2. Which keys sit at the top level of `auth` for an OAuth credential?**
There are five: `type`, set to `"mcp_oauth"`, then `mcp_server_url`, `access_token`, `expires_at` and `refresh`.

**3. A draft places `refresh_token` beside `access_token` and `client_secret` beside `client_id`. What is the corrected hash?**
`refresh_token` moves inside `refresh`, and `client_secret` moves inside `token_endpoint_auth`, which is itself part of `refresh`. For Slack the result is:

```ruby
auth = {
  type: "mcp_oauth",
  mcp_server_url: "https://mcp.slack.com/mcp",
  access_token: "xoxp-...",
  expires_at: "2026-04-15T00:00:00Z",
  refresh: {
    token_endpoint: "https://slack.com/api/oauth.v2.access",
    client_id: "1234567890.0987654321",
    scope: "channels:read chat:write",
    refresh_token: "xoxe-1-...",
    token_endpoint_auth: {
      type: "client_secret_post",
      client_secret: "abc123..."
    }
  }
}
```

The `expires_at` value is a timestamp string, and `scope` is a single string, with the two Slack scopes in this example separated by a space.

**4. The vault has served its purpose. Which call archives it?**
`client.beta.vaults.archive(vault.id)` does, with the vault ID as its argument.